# How to run the MCP Inspector web client behind a reverse proxy

These steps configure the MCP Inspector's web backend through environment variables so that it works under public hostnames.

**1. List the origins.** Put them in `ALLOWED_ORIGINS`, separated by commas. The built-in defaults are discarded once you set it, because the value replaces them.

**2. Check the `Host` header your proxy sends.** The backend replies `403` to a `Host` it does not accept. It always accepts `localhost`, `*.localhost`, IPv4 literals, bracketed IPv6 literals, the bind host (except a wildcard one) and the hostname of each `ALLOWED_ORIGINS` entry. If the proxy rewrites `Host` to some other name, add that name to the comma-separated `MCP_INSPECTOR_ALLOWED_HOSTS`.

**3. Write host entries as bare names.** A leading dot, as in `.example.com`, admits the domain together with its subdomains. Ports are not compared, so leave them off. Any entry with a scheme, port, path, wildcard or whitespace is dropped with a warning.

**4. Publish the MCP Apps addresses.** `MCP_SANDBOX_FULL_ADDRESS` takes the public URL of the MCP Apps sandbox proxy. `MCP_APP_ORIGIN_FULL_ADDRESS` takes the public origin that serves documents for apps declaring `_meta.ui.domain`.

```bash
export ALLOWED_ORIGINS=https://inspector.example.com
export MCP_INSPECTOR_ALLOWED_HOSTS=inspector-upstream.internal
export MCP_SANDBOX_FULL_ADDRESS=https://sandbox.example.com
export MCP_APP_ORIGIN_FULL_ADDRESS=https://apps.example.com
mcp-inspector --web
```

Here `inspector.example.com` passes the `Host` check because it appears in `ALLOWED_ORIGINS`, and `inspector-upstream.internal` passes because it is listed as an extra host.